A shared map that a user and Claude build together, a set of results the user keeps consulting between follow-up questions, and a preview that changes with each turn of the chat have one need in common: they should stay visible while the conversation moves on. For an MCP App, an interactive interface shown in Claude, that need points to the side panel on web and desktop. Shared documents, boards, and editors fit there too, wherever the organization and conversation make the panel available.